Jonas works in `packages/billing` inside a monorepo with several `.claude/` directories. He wants a billing-specific multi-agent check to live beside that package, but his first save landed at the repository root.

The check is a Claude Code dynamic workflow, a script orchestrating many subagents (paid plans, API access, supported cloud platforms; turned on in `/config` on Pro). Saving to the project location writes to the closest `.claude/workflows/` that already exists between the working directory and the repository root. If none exists yet, it uses the root. Once `packages/billing/.claude/workflows/` exists, saves from that package go there.

Loading follows the same path: project workflows come from every `.claude/workflows/` between the working directory and the root. When several define the same name, Claude Code runs the one nearest the working directory, so the billing version wins while Jonas works there.